While tidying the company's deployed Claude Code configuration, an administrator named Bart finds an entry that seems to do nothing. He remembers it had to do with reports that Claude wrote up for users, and he can't find any trace of that behavior to test against.

The entry is `feedbackDrafts`. Claude Code removed this setting on December 7, 2026, together with Claude-drafted feedback, the feature it belonged to. Its scope was user or managed, so the places to look for leftovers are a developer's `~/.claude/settings.json` and the managed settings the organization deploys. Bart shouldn't confuse it with `feedbackSurveyRate`, a separate key that changes how often the session quality survey appears and can go in any settings file.